**A rejected `managed-settings.json` on Linux**

`/etc/claude-desktop/managed-settings.json` is rejected by Claude Desktop on third-party (3P) when it fails the app's ownership and permission checks, such as root ownership or the ban on group- and world-writable permissions. None of the settings in a rejected file are applied. The app continues to treat the device as managed, and local settings are disabled as well until the file is fixed and the app is relaunched.